Two fields named type

Aiko, a QA engineer, is writing a mock response for tests of code that fetches a skill. Her fixture sets `source` to the plain string `"custom"`, and she is unsure whether the dates should be numbers.

The example 200 response of the Claude API's beta Get Skill endpoint, `GET /v1/skills/{skill_id}`, shows the shapes to imitate. The top-level `type` is `"skill"`. The `source` field is an object with its own `type`, shown as `{"type": "custom"}`. The `id` looks like `skill_01JAbcdefghijklmnopqrstuvw`, although the format and length of IDs may change over time. Both `created_at` and `updated_at` are timestamp strings.

These fields in her corrected fixture read:

```json
{
  "id": "skill_01JAbcdefghijklmnopqrstuvw",
  "type": "skill",
  "source": {"type": "custom"},
  "created_at": "2024-10-30T23:58:27.427722Z",
  "updated_at": "2024-10-30T23:58:27.427722Z"
}
```